**Q: Aren't Claude skills basically long prompts in markdown? Our process depends on a Python script and an Excel template, so I figured skills wouldn't cover it.**

Custom Claude skills can carry both. Markdown files such as the required `SKILL.md` supply instructions and documentation, and a skill can bundle three other kinds of files with them:

- **Scripts:** Python, JavaScript or other executable code for complex operations.
- **Templates:** pre-built files that can be customized, such as Excel or document templates.
- **Resources:** supporting data files, configuration or assets.

In your case, the Python file goes in the skill's optional `scripts/` folder and the spreadsheet in `resources/`, for example as `scripts/process.py` and `resources/template.xlsx`. Those files can be referenced and used while the skill executes.